A budget officer has three Excel workbooks and wants to know which ones Claude can handle comfortably. Counting used cells across all sheets, they hold about 400,000, 3 million, and 7 million cells.

Claude for M365 has directional size bands for Excel, measured in total used cells across all sheets:

- Under 1 million: works well.
- 1 to 5 million: higher risk, so narrow the requests.
- Over 5 million: use at your own risk.

His smallest workbook works well. For the 3-million-cell file, he should narrow each request, for example by naming the sheet and range. The 7-million-cell file is in the riskiest band, so he could copy the needed sheets into a new workbook. The bands are guides, since the risk of a step that never finishes rises steadily without a sharp threshold.